INC-2190, a sample incident in the seed memory of Anthropic's "Ship Your First Managed Agent" workshop, shows how a cold cache (one that has been emptied) looks in logs. In this fictional case, `cache_hit` lines dropped to zero. Meanwhile `sku_stock` queries, which normally almost never occurred, went to about 1/s on every request, because lookups were reaching the backing database, db-inventory. The cause was a Redis restart during maintenance that emptied the SKU availability cache, which refilled on its own in about six minutes.